A market research tool has an agent compile long competitor reports, driven from a Go worker. The worker quits its event loop whenever the session reports an error and marks the report as failed, without looking at anything the session does afterwards.

In Claude Managed Agents, a session error event is no reason to stop reading: work can stay open after it, so the worker should keep streaming. The Go SDK's beta type is `anthropic.BetaManagedAgentsSessionErrorEvent`, with the text in `event.Error.Message`. Log it and let the loop continue:

```go
events:
for stream.Next() {
    switch event := stream.Current().AsAny().(type) {
    case anthropic.BetaManagedAgentsSessionErrorEvent:
        fmt.Printf("\n[Error: %s]\n", event.Error.Message)
    case anthropic.BetaManagedAgentsSessionStatusIdleEvent:
        if event.StopReason.Type != "requires_action" {
            break events
        }
    case anthropic.BetaManagedAgentsSessionStatusTerminatedEvent:
        break events
    }
}
```

The exits belong to the status events shown. Errors of the stream itself, which `client.Beta.Sessions.Events.StreamEvents` opened, are checked separately with `stream.Err()` after the loop.